A support tool lets Claude look up an order and update a record, and the staff want a short account of what was done. Claude's latest models might not offer one, since they are less verbose than previous models and can proceed from a tool call to the next action without commentary. Some models differ from this default. A one-sentence summary request restores the visibility:

```text
After completing a task that involves tool use, provide a quick summary of the work you've done.
```